Suppose a fintech team's watchlist is checked and an Advance Notice of Proposed Rulemaking (ANPR) on open banking turns up. Because an issue area in the notice touches one of the watchlist's always-material categories, it is classified as review-worthy. It does not become "always material", since compliance impact is zero until a rule issues. The same limit applies to a Request for Information (RFI). This rule is one of the instructions to Claude in reg-feed-watcher, a skill of the regulatory-legal plugin in Anthropic's claude-for-legal GitHub repository.